Trying a different amount of model work for a single Claude Code run should not alter later sessions. The in-session `/effort` command is a poor fit for that, because the level it sets carries into the next session (max is the exception, as it stays session-only). A launch-time option avoids the carryover by applying to just the session it starts. That option is the `--effort` flag followed by a level name, as in:

```bash
claude --effort low
```